The single-cell-rna-qc skill gives Claude the ability to perform quality control (QC) on single-cell RNA-seq data. Its analysis follows scverse best practices, applies MAD-based filtering, and produces comprehensive visualizations. The skill is an add-on that comes as a ZIP file and can be installed in Claude Code or uploaded in Claude.ai.